**Q: I assumed the IronFlock connector for Claude was read-only, just for looking at factory data. Is that so?**

That assumption is mistaken. According to its Claude marketplace listing, the IronFlock connector can also make changes: it lets you deploy, update and manage applications across distributed edge devices. Alongside that, it supports day-to-day upkeep of those devices and apps. You can monitor device health, troubleshoot applications and analyze system logs through Claude. Tools in its list such as `create_app`, `edit_app`, `create_release`, `get_appliance_health` and `get_app_logs` match these tasks. What you can actually change is governed by scoped API keys and your existing IronFlock user permissions.